An events agency has an agent build seating plans, and the developer retrieves each one by having it printed into a chat reply and scraping the text. He would prefer to download a file.

Claude Managed Agents (beta) has a directory for this. Files the agent writes to `/mnt/session/outputs/` become available through the Files API, scoped to the session. He asks for the plan to be saved there, then lists and downloads it in Python. Filtering by `scope_id` requires the `managed-agents-2026-04-01` beta header:

```python
files = client.beta.files.list(
    scope_id="sesn_abc123",
    betas=["managed-agents-2026-04-01"],
)
for file in files:
    print(file.id, file.filename)

content = client.files.download(files.data[0].id)
content.write_to_file("output.txt")
```

An output can appear a few seconds after the session goes idle. If the plan is missing, he lists again after a short delay.